An accountant with many self-employed clients hears that one of them will be sending over a tax estimate to check, and she wants to know what such a document holds. The tax-season-organizer skill in Anthropic's Small Business plugin shows one in its quarterly estimate example. The estimated tax summary opens with its preparation date and two labels:

```
## Estimated tax summary — Q2 2025
Prepared April 24, 2025 · For review by your accountant · Not tax advice
```

Below the heading come year-to-date and annualized net profit, the assumed business type, self-employment tax, a federal income tax estimate, total annual liability and the quarterly payment. A safe harbor note on avoiding an underpayment penalty follows, and a list of assumptions closes the document. The labels match the plugin's stated limit: it does not provide financial, tax, legal, or HR advice.